**My Analytics API cost numbers look a hundred times too big if I read them as dollars, and after converting, my monthly total is low. What am I missing?**

Two details of the Claude Enterprise Analytics API cost report (beta, `GET /v1/organizations/analytics/cost`) likely explain this. First, amounts are in cents, not dollars, and they can include fractions of a cent. They already reflect your discount, so don't apply it again, though they still may not match your invoice. Second, each call returns at most 1000 rows. When the response has `has_more` set to true, more rows remain, and you need to keep paging until it isn't. Stopping after the first page leaves your totals short.